A prompt could persist in Claude Desktop 6.28899.2 (2026-11-19) for a plugin's MCP server run by Claude Code. One cause was a task already running when `allowedPluginMcpServers` or `deniedPluginMcpServers` changed. Another was a pending relaunch after a served change to those lists, or after a served policy not allowing the tool. A third arose with either list set or `isLocalDevMcpEnabled` at `false`, when the computer's own Claude Code managed settings held MCP server settings or lacked `"parentSettingsBehavior": "merge"`. Each defeated an `allow` in `orgPluginSettings[].tools[].permission` or `managedMcpServers[].toolPolicy`.